Among the civil-mode guardrails of the `/claim-chart` skill in Anthropic's claude-for-legal repository, one is labeled "Pleaded counts only." It tells Claude to chart what is actually pleaded and not to add a count the complaint doesn't allege just because the facts might support it, since that is a different analysis. Another covers affirmative defenses: when mapping them, Claude notes whether the burden is on the defendant, as it is for most, or whether raising the defense shifts a burden to the plaintiff.